**Both have "5.6" in the name, so is Claude Sonnet 5.6 to Claude Opus 5.6 a drop-in swap?**

It's close, with a few catches. Your thinking and tool choice settings carry over, and both models default to `medium` effort.

Here is what still needs attention in Messages API code:

- **Price:** Claude Opus 5.6 has higher input and output prices than Claude Sonnet 5.6.
- **Data retention:** Check the requirement that Claude Opus 5.6 has. A request that doesn't meet it can return a 400 error.
- **Advisors and fallbacks:** Replace any Sonnet model that you name in either role. With the advisor tool (beta), the API rejects Sonnet models as advisors for Claude Opus 5.6.

The Claude API model ID goes from `claude-sonnet-5-6` to `claude-opus-5-6`.